Assign first, start second: that order applies when a model gateway's Microsoft Entra ID app registration requires an app role from a self-hosted Claude Managed Agents server. The role goes to the server's own Azure identity, because the gateway token is issued to that identity, which is configured as it would be for Entra ID with Microsoft Foundry. If the server is already running when you grant the role, the change waits for the next token that the server obtains. This concerns the `azure` value of `inference.credentials.supplier`.